Twelve eval tasks, each tied to a business outcome, tell participants whether their changes to an outdoor-gear retailer's inventory agent helped. The task IDs run from R1 to R9 and from F1 to F3. This suite belongs to the StockPilot workshop, which ran as W5 at Code with Claude 2026 under the title "Compose multi-agent systems with Skills and MCP". Its files sit in anthropics/cwc-workshops under `agent-decomposition/`, and one command runs all 12 tasks against the original agent:

```bash
uv run evals --agent before
```